Sticky notes are Ravi's system for future chores. The current one says to remove the old checkout code once the rollout has finished. He would prefer that the work simply happen on the right day, once, and not repeat.

A one-off schedule on a Claude Code cloud scheduled task fits. The task is a saved prompt with repositories that runs in the cloud, in research preview on Pro, Max, Ultra, Team and Enterprise plans, and a one-off schedule runs it a single time at a specific timestamp. Ravi writes a prompt that asks for a cleanup PR and sets it for after the rollout ends. The same kind of schedule suits a reminder later in the week or follow-up work after an upstream change ships.

One-off runs are not exempt from limits: they count against the same hourly limit as other scheduled runs.